Tomas maintains an internal engineering wiki written in markdown, where each topic begins with a `##` heading. He wants one retrievable piece per topic for his RAG (Retrieval Augmented Generation) pipeline, without counting characters or sentences.

Section-based chunking does this in two lines. The Python version from the Claude Academy course "Claude with Amazon Bedrock", with the `re` import it needs, looks like this:

```python
import re

def chunk_by_section(document_text):
    pattern = r"\n## "
    return re.split(pattern, document_text)
```

The pattern `r"\n## "` matches a newline followed by two hash marks and a space, so `re.split` cuts the document at each `##` header and returns the pieces as a list. This is a form of structure-based chunking, which depends on consistent formatting. It won't work reliably on plain text files or on pages where authors format headers inconsistently.